**`CLAUDE_CODE_AUTO_MODE_SERVER=1`**

This setting has Claude Code send auto mode's server-side checks through an `ANTHROPIC_BASE_URL` gateway that needs `CLAUDE_CODE_DISABLE_EXPERIMENTAL_BETAS=1`, the switch that stops pre-release capabilities. Keep that switch and add the new variable in the shell or in user settings:

```bash
export CLAUDE_CODE_DISABLE_EXPERIMENTAL_BETAS=1
export CLAUDE_CODE_AUTO_MODE_SERVER=1
```

Location matters in one case. If managed settings are what set `CLAUDE_CODE_DISABLE_EXPERIMENTAL_BETAS`, then `CLAUDE_CODE_AUTO_MODE_SERVER=1` belongs in managed settings too.